Claude Fable 5 changed the calculus for days-long agentic runs, according to Yusuke Kaji, General Manager of AI for Business at Rakuten, because it checked its own work far more often than any prior model. In Anthropic's July 2026 article, Kaji praised its self-reflection and self-verification. He said the model understood its mistake before he pointed it out at 2 a.m. or 3 a.m., "so that I can sleep."